**The customer sent only a STEP file. I figured the estimate would pull tolerances straight from the 3D model. Is that how claude-for-manufacturing works?**

It isn't. A STEP or other 3D file with no drawing is path C1 in the plugin's geometry estimate contract, and a C1 feature row read from a STEP file has no tolerance to read. Its `tolerance` is null, its `reading_basis` (the field recording how a feature was read) is `unreadable_flagged`, and it appears on `unreadables`, the list of what could not be read.

Path A, the other case without a drawing, differs. There the customer supplies text specifications, and every feature row has `reading_basis` `from_text`.